**Q: A teammate claims that adding web search to a Claude request rules out zero data retention and HIPAA entirely. True?**

That's too broad. For `/v1/messages` requests that include a `web_search` tool, the tool is eligible for zero data retention (ZDR), with restrictions that apply to Covered Models, and it is eligible for HIPAA.

Your teammate may be thinking of the version exception. `web_search_20260209` and later versions are, by default, not eligible for Legacy ZDR, EFS ZDR or HIPAA readiness. The cause is dynamic filtering, in which Claude writes and runs code that filters search results before they reach its context window. Setting `"allowed_callers": ["direct"]` on the tool turns dynamic filtering off. These terms name `/v1/messages` with a `web_search` tool as the endpoint they apply to.